`autoModeEnabled`, when `true` in a third-party (3P) deployment of Claude Desktop, gained a wider effect in v19.56994.1 (2026-12-22): new scheduled tasks, and projects with a main chat, start in Auto mode. In that mode, a safety check decides on most actions in place of a person. Projects and tasks for which a person picked a mode keep that mode.